**Tracing changes to an organization's desktop extension allowlist**

An auditor who wants to know when a desktop extension joined or left an organization's allowlist can read both events from the Claude Compliance API. Each event names the extension by its DXT extension ID in `extension_id`, so additions and removals of one extension can be paired. An addition shows up as `desktop_extension_allowlisted` and a removal as `desktop_extension_removed_from_allowlist`. This request filters the feed to those types:

```
GET /v1/compliance/activities?activity_types[]=desktop_extension_allowlisted&activity_types[]=desktop_extension_removed_from_allowlist
```